**A misspelled tag key and the error it triggers**

One typo in a tag key name is enough for the Claude Admin API to refuse a project tags request (beta). The API compares each name in `tags` with the tag keys that the organization has defined in claude.ai's settings, and the match has to be exact. Retrieve the list of tag keys, then copy the `key` value from there. The response for this mistake has status `400` and the error code `unknown_tag_key`.